Sailors get a morning weather briefing from a marina app built on the Claude API. Its developer logs every response's `usage` object, sums all the tokens, and multiplies by a price she remembers from launch week. She now wants a figure she can defend.

Pricing a `usage` object means separating four token counts, each billed at its own rate:

- **Regular input**, at the input rate.
- **Cache writes**, at 1.25x input for the 5-minute duration and 2x input for the 1-hour duration.
- **Cache reads**, at a fraction of base input that differs by model.
- **Output**, at the output rate.

She multiplies each count by its rate and adds the four results. The values come from Anthropic's pricing page, read when she fetches the rates. Remembered numbers are not acceptable, and a cache-read fraction borrowed from another model may not apply to hers.